# Decision guide: typed tool or `parse()` in the Anthropic Rust SDK

Two features of the Anthropic Rust SDK (beta) start from a Rust struct that derives `serde::Deserialize` and `schemars::JsonSchema`. They solve different problems. The setup is shared, and it enables the `schemars` Cargo feature on the `anthropic` crate:

```bash
cargo add anthropic schemars serde --features anthropic/schemars,serde/derive
```

**Choose a typed tool when the struct describes input to your code.** If Claude needs something looked up, such as the weather, define the arguments as a type. The `schemars` crate turns that type, doc comments included, into the tool's schema, which replaces a hand-written one.

```rust
#[derive(serde::Deserialize, schemars::JsonSchema)]
struct GetWeather {
    /// The city to look up
    city: String,
}

let tool = Tool::for_type::<GetWeather>("get_weather").description("Get the weather in a city");
```

Pass the result to `.add_tool(tool)` on `MessageCreateParams::builder()`.

**Choose structured outputs when the struct describes the answer itself.** Structured outputs make Claude reply with JSON that fits your type. Calling `parse()` in place of `create()` requests that JSON and deserializes it, and `parsed_output` holds the value.

```rust
#[derive(serde::Deserialize, schemars::JsonSchema)]
struct Order {
    product: String,
    /// Unit price in dollars
    price: f64,
}

let params = MessageCreateParams::builder()
    .model(Model::ClaudeOpus5_6)
    .max_tokens(1024)
    .messages([MessageParam::user("Extract the order: one notebook for $4.50")])
    .build();
let reply = client.messages().parse::<Order>(params).await?;
let Order { product, price } = reply.parsed_output?;
```

Pulling a product and a price out of a sentence is a case for `parse()`. Fetching live data in the middle of a conversation is a case for a tool.